**Briefing: Metaview's Code with Claude session on application review**

"How Metaview built self-improving prompts for application review" is a Code with Claude session about Metaview, a company whose users are recruiters. Its page on claude.com carries a short description in Metaview's own voice and offers a recording to watch.

*What Metaview says it does.* The company introduces itself by the volume of work it supports: "At Metaview, we help recruiters sift through thousands of resumes a day." That sifting of resumes is the application review named in the session title.

*The problem it identifies.* An evaluation system judges applications against criteria. By Metaview's account, most such systems fix those criteria upfront, and they are rebuilt every time preferences change.

*What it says it built.* Metaview describes taking a different route for its own system: "We built one that learns from every decision recruiters make and evolves with them." Recruiters' decisions are what the system learns from, and the claim covers every decision they make.

*Whose claims these are.* The daily resume volume, the characterization of most evaluation systems and the description of the learning system all come from Metaview. The session title names the approach "self-improving prompts."